Tomás is building an agent for a utility's billing team. So far he has worked with made-up records, and he needs to see the real information that goes into the billing process and what comes out of it. He is unsure what to ask for or whom to ask.

Anthropic's article "Don't let infrastructure slow down your agent build" (December 14, 2026) calls this request production data access and places it among the things to request in week one. The ask is read-only access to the workstream's input and output data sources. Business unit IT or central platform infrastructure teams usually own it, so they are where Tomás starts.

Approvals and sign-offs from the requisite teams are what can slow it down. Anthropic reports that data access took about five months on one project, which is a reason to file the request early.